An interview campaign, in Ontora, is a group of interviews around a shared topic. Ontora gathers knowledge from a company's employees through AI-led conversations, and the campaign is how related interviews are grouped together. With the Ontora connector in the Claude marketplace, users can create and edit campaigns from Claude, add participants to them and track their progress.